**Forum answer: "Two agents, same model, different handling of declined requests"**

*The question.* "We run self-hosted Claude Managed Agents with the `anthropic` inference provider (the Claude API). Agent A pins a region and agent B doesn't. When a safety classifier declines a request, only B sometimes still gets an answer. Why? We also plan to move to `vertex`."

*The answer.* B is getting server-side fallback, in which another Claude model answers a request that the classifier declined. Your server asks for it by default and makes an exception for agents that pin a region. A sets `inference_geo` (`inferenceGeo` in Java and PHP, `InferenceGeo` in C# and Go), so it is excluded. Anthropic chooses the fallback model, and it might be less capable than the one B names.

To confirm, retrieve B's session after such a reply, since no event announces a fallback. When a fallback model wrote the latest reply, the session shows that model's ID instead of the agent's own.

The difference ends with the move, because fallback and region pinning both exist only with `anthropic`. On `vertex`, a declined request ends the turn with a refusal, and the server refuses requests that set `inference_geo`. A itself keeps running and still shows its region, but the server ignores the pin without warning. Check before you switch that the new provider runs in that region.

Expect two more quiet changes. `vertex` doesn't support `web_fetch`, so agents run without it while their definitions still list it. Fast mode isn't available there either, so existing agents with `speed` set to `"fast"` run at standard speed once the server stops accepting it. Neither change produces an error.